**Adjusting an agent's web domains partway through a session**

To change which domains a tool's web settings allow or block for the remainder of a Claude Managed Agents session, a developer does not have to start over with a new session. Updating the session's tools with revised `allowed_domains` or `blocked_domains` values puts those filters in force from then until the session ends. Managed Agents is in beta and uses the header `managed-agents-2026-04-01`.